**The default behind an omitted `effort`**

`effort` (C#, Go: `Effort`) in an agent's `model` field sets the effort level on Claude Managed Agents (beta). When an update to a new model omits it, a default level for that model applies, provided the model takes an effort level. That default might differ from the one the same model has on the Messages API. Choose the level again at each model change, beginning with the new model's recommended level.